# Troubleshooting: "We Allowed the Host" in Claude Desktop on 3P

**Applies to:** Claude Desktop on third-party (3P), the app deployed with an inference provider such as Google Cloud's Agent Platform, Amazon Bedrock, or Microsoft Foundry.

**Symptom.** An administrator reports that a host is allowed, yet something in the app still can't reach it.

**First question: allowed where?** Opening a host on the organization's firewall differs from the agent egress allowlist, so find out which of the two the administrator changed.

Drawings show how a setting in the app and a firewall rule can both matter. In Claude Desktop 20.3155.0 or later, a drawing that Claude makes in a conversation can load libraries from a site such as `unpkg.com` if an entry of `allowedEgressHosts` that isn't an object allows the site, and the perimeter firewall must allow it too. With no list, drawings in tasks and chats reach no site, while a Code session on a device configured only by the local configuration file can reach all six permitted sites. When `disableNonessentialServices` is `true`, drawings reach no site.

**Second question: was a whole group of firewall hosts missed?** There are five groups to compare against your rules. They are the always required hosts, the inference provider hosts, the hosts for updates, telemetry, and services, the hosts for optional features, and the hosts for updates inside the virtual machine.

**Third question: which telemetry is missing?** The app has two telemetry paths. Crash reports and product analytics go to Anthropic by default. Session activity can be exported to your own OpenTelemetry collector, independently of what Anthropic is sent. An empty collector may mean that the export hasn't been set up, because it is off until then.